**Timeline: a failed unlink followed by a relink**

This illustrative case involves an app using Linked billing in Claude Platform OAuth (a Beta Service, subject to change). A connection, identified by a `connection_id`, ties a customer's Claude organization to a user profile.

**Monday, 09:00.** The back end calls the unlink endpoint:

```bash
curl https://api.anthropic.com/v1/user_profiles/uprof_01HV9Z/unlink \
  -H "authorization: Bearer $ANTHROPIC_AUTH_TOKEN" \
  -H "anthropic-version: 2026-10-21" \
  -H "anthropic-beta: user-profiles-search-2026-08-30" \
  -H "content-type: application/json" \
  -d '{"oauth_app_id": "clid_01ABcDeFgHiJkLmNoPqRsTuV"}'
```

Each part matters. Without the `anthropic-beta` header the answer is `404`, the same status as for a nonexistent profile. Without `oauth_app_id`, or with a value not in the form of a client ID, it is `400`. The token must belong to that app's operator service account and must not be limited to one session, or the answer is `403`.

This call returns `503`, so only some connections may have ended.

**Monday, 14:00.** The customer approves the app again, which creates a new connection.

**Monday, 16:00.** An engineer considers repeating the unlink with backoff. A repeat works within a day of the first request, but it would also end the 14:00 connection.

**Wednesday.** A repeat no longer helps. It can return `200` with an empty list while leftover connections keep OAuth tokens or billing access.

The engineer instead sends a revocation request to `auth.claude.com`, using the app's client authentication, for each `connection_id` stored before Monday 09:00. That method works at any time, ends what is left, and leaves the 14:00 connection alone.